`/m5-onboard` and `/cardputer-buddy` are the two skills in Anthropic's cwc-makers plugin for Claude Code, and they cover different stages of work with an M5Stack Cardputer-Adv. `/m5-onboard` is the full provisioning playbook: detecting the device, flashing it, installing apps, and the gotchas along the way. `/cardputer-buddy` is for iterating on apps after onboarding, and it covers push, tail and the REPL (read-eval-print loop).